Looking for the model or system prompt in the session request of Anthropic's minimal Claude Managed Agents (beta) Java example turns up nothing, because the session only points at an agent that already has them:

```java
SessionCreateParams.builder()
    .agent(BetaManagedAgentsAgentParams.builder().id(agent.id()).version(agent.version()).build())
    .environmentId(environment.id())
    .asyncTools(BetaManagedAgentsSessionAsyncToolsEnabledParams.builder().build())
    .title("Quickstart session")
    .build();
```

The agent's name, `claude-opus-5-6`, the system prompt and the toolset were set earlier through `AgentCreateParams`. Per-session overrides of model, system and tools are possible with `agent_with_overrides`.